An answer that says more than its reference could still pass the grading in Anthropic's Claude Cookbook guide to retrieval augmented generation (RAG), published July 2, 2024. In the recorded run, the judge model Claude 3.5 Sonnet accepted longer responses with added examples, implementation detail or further metrics, provided that nothing critical from the reference was missing and nothing conflicted with it. The guide calls the pipeline's output the Generated Answer and the reference the Correct Answer. Answers meeting both conditions were given `is_correct` set to true in the end-to-end evaluation.